A community theater's casting helper no longer gets agent callbacks, and the Claude Console shows the destination switched off. The volunteer developer is about to delete it and start over, without knowing what went wrong.

Deleting isn't required. An auto-disabled Claude Managed Agents webhook endpoint (beta, Claude API and Claude Platform on AWS) states its cause in a machine-readable `disabled_reason`:

- `auto-disabled: endpoint URL returned a redirect (3xx)`
- `auto-disabled: endpoint URL resolved to an invalid address`
- `auto-disabled after sustained delivery failures`

All three are reversible. The developer resolves the issue that the reason names and then re-enables the endpoint in Console. The exception is an endpoint that has been replaced with a new one.

Re-enabling doesn't recover the gap: events emitted while the endpoint was disabled aren't replayed. To catch up, the app lists or fetches its sessions through the API.